Looking for the callback address to register

Tomás has registered many web applications with Google, so he expects to enter a callback address. He is setting up in-app Google sign-in for Claude Desktop on 3P with Google Cloud's Agent Platform (formerly Vertex AI) for his hospital's analytics group, and he cannot work out which address to type.

He does not need one. In the Google Cloud Console he opens **APIs & Services → Credentials**, chooses **Create credentials → OAuth client ID**, and selects **Desktop app** as the application type. Clients of that type automatically permit loopback redirects, meaning redirects back to the user's own machine at `http://127.0.0.1:<port>`, so no redirect URIs have to be added.

Google generates two values that Tomás records: a **Client ID** ending in `.apps.googleusercontent.com`, and a **Client secret**. Both go into the managed configuration that he distributes to Claude Desktop.